Server-side invalidation of the Claude prompt cache occurs when thinking is enabled on a model that strips thinking blocks from prior turns. It applies only to models with that stripping behavior. The visible result is `cache_creation_input_tokens`, the count of tokens written to the cache, landing near the full conversation size request after request. Since the invalidation happens on the server, a diff of request payloads cannot point to it, and neither can cache diagnostics.